Work in Claude Managed Agents is split across two places. The agent loop, made up of Claude and the tool calls it issues, lives on Anthropic's orchestration layer. When the loop needs to run a bash command, operate on a file or execute code, a tool call carries that action to a separate, isolated compute instance. That instance is the Container: tools execute in it, while the loop stays outside.